# How to prepare a Slack channel for an agency partner in Claude Tag

Use these steps when outside collaborators join a Slack channel as guests and you want Claude Tag, the Claude app for Slack, to keep answering without bringing in the rest of your organization's setup.

1. **Check the version.** Confirm that the **New** Claude Tag version answers in the channel. Where the scope is still on **Legacy (disabled)**, choosing **Channel only** leaves a guest channel treated as **Restrict**, so Claude won't reply.

2. **Choose the value.** Open the channel's page under **Claude's access > Channels**, go to the **Advanced** tab, and in the **Access** group set **How should Claude work in channels with guests** to **Channel only**. An Owner or a Claude Tag admin can make this choice.

3. **Reread the instructions.** Claude follows the channel's instructions, and those in any bundle attached directly to the channel, in replies that guests can read and respond to. Assume that everyone in the channel, guests included, can see them.

4. **Review the channel's notes.** While a guest is present, these notes are Claude's only memory; it can neither read nor save workspace notes. Claude reads and edits the channel's notes for anyone it answers, and it can repeat or change them when a guest asks, so treat them as visible to guests.

5. **Decide on Respond automatically.** This channel setting is on by default and behaves the same with a guest present. While it's on, workspace members' messages reach Claude without a mention, and Claude may answer some of them unprompted. A guest's message that doesn't mention Claude, posted outside the threads Claude is part of, counts only as context. Turn the setting off for the channel if Claude should reply only to @-mentions and in threads it's already part of.